During setup, a lawyer who advises several companies described himself as in-house. Now he tries to open a separate space for a new client, and none gets created.

The `matter-workspace` skill in the product-legal plugin (Anthropic's `anthropics/claude-for-legal` repository) explains why. It tells Claude to begin by reading `~/.claude/plugins/config/claude-for-legal/product-legal/CLAUDE.md` and checking the `## Matter workspaces` section. When `Enabled` is `✗`, the skill does not run. Claude is also told not to raise an error, because the disabled state is the expected one for in-house users.

Instead, Claude is to explain that matter workspaces, which keep each client's context separate, are off, and that someone who works across multiple clients should re-run the setup interview and select a private-practice setting:

```
/product-legal:cold-start-interview --redo
```

A true in-house user with one client doesn't need `/matter-workspace` at all.